# Worked example: a short script that tries a beta feature with the Anthropic Python SDK

A developer wants a small Python script that enables the context editing beta on one Claude API request, prints any response fields that the SDK doesn't document, and releases its connections at a known point.

```python
from anthropic import Anthropic

with Anthropic() as client:
    response = client.beta.messages.create(
        model="claude-opus-5-6",
        max_tokens=1024,
        messages=[{"role": "user", "content": "Hello, Claude"}],
        betas=["context-management-2025-06-27"],
    )
    print(response.model_extra)
```

**Reaching the beta API.** The call starts with `client.beta`, the property through which most beta API features are accessed. Beta features exist so that developers can try new functionality and give early feedback.

**Turning on one feature.** A specific beta is enabled by listing its beta header value in `betas` when the message is created. For context editing, that value is `context-management-2025-06-27`.

**Inspecting undocumented properties.** SDK responses are Pydantic models. Properties outside the documented ones are available as extra fields, and `response.model_extra` gathers all of them in a dict. A single extra field can also be read as an attribute, in the style of `response.unknown_prop`, where `unknown_prop` stands for the field's name.

**Closing connections.** The `with` statement closes the HTTP client as soon as the block ends. A script written without it could call `client.close()` for a manual close. With neither, the SDK falls back on its default and closes the underlying HTTP connections when the client object is garbage collected.